Step 9.2, "Exclusions", of the fictional Acme Insurance manual in the desk_agent eval (Anthropic's claude-cookbooks) applies the manual's Section 4 exclusion table with some clarifications. EXCL-08 never applies to a family member living at the named insured's address, though it does apply to family who live elsewhere and to people who are not family. A named excluded driver falls under EXCL-03 whatever their relationship or permission. EXCL-05 does not apply when endorsement END-CU-22 is on the policy. An exclusion reaching the whole loss gives DENY; EXCL-04 and EXCL-10 only remove or limit individual estimate lines.